**Q: My Claude agent starts ambitious plans and runs out of room halfway. Can I tell it how much it has to work with?**

Use a task budget. It tells Claude how many tokens it has for a full agentic loop, so it can plan its work and finish before the budget runs out.

A session budget is a different control: a hard spending limit in US dollars on one session, measured at public list prices. A Managed Agents budget's amount is given in cents, so `"500"` means $5.

To size things ahead of time, token counting tells you how many tokens a message contains before you send it to Claude.